**Do Owner accounts belong in our MCP tunnel risk register? They never touch the servers.**

Our Primary Owner handles admin settings in Claude Enterprise and has no access to the cluster.

**Answer:** Include them. An Owner or Primary Owner can create both tunnel tokens, the connect token and the setup token. Whoever holds that person's claude.ai session therefore has enough, with no other credential, to impersonate your tunnel proxy and read requests.

Map exposures to responses like this. If an Owner's account could be exposed, follow the compromise response. The same applies when both tokens or a private key could be exposed. When only one kind of token could be exposed, follow the leak response.